The Claude GitHub App is the author of pull requests that Claude Tag opens while working in a Slack channel. Claude Tag is Anthropic's hosted Slack app, and in channels it acts with credentials of its own, which an admin provisions. A pull request created there therefore comes from the app, not from the person who tagged `@Claude` with the task. This differs from Claude Code, which acts with the user's own credentials.